**Q: How do we make sure someone actually sees a Safety Case when it shows up? This is for EFS on Bedrock.**

Turn on S3 event notifications for two locations in the bucket: `review-cases/` and `review-notices/`. Covering both is what keeps a Safety Case from going unnoticed.

Under Enterprise Frontier Safeguards (EFS) on Amazon Bedrock, each eligible end customer's retained data is stored in an S3 bucket with a KMS key, and the party that holds those two resources is also the party that reviews Safety Cases. If your platform holds the bucket, your team does the reviewing and configures the notifications. If the end customer holds it, they review the cases and set up the notifications when they create the bucket.